# Worked example: following a Claude Design migration to claude.ai artifacts

A member of an organization starts moving Claude Design projects to claude.ai artifacts and later asks to stop. An admin reconstructs the sequence from the Compliance API activity feed with this request:

```
GET /v1/compliance/activities?activity_types[]=design_systems_migration_started&activity_types[]=design_systems_migration_stop_requested&activity_types[]=design_project_artifact_published
```

**The start.** `design_systems_migration_started` shows that a member launched a migration run. The run publishes Claude Design projects as claude.ai artifacts, and the `project_types` field lists which types of project it covers. At a HIPAA organization, a separate type, `design_project_statement_accepted`, records that a member chose to move projects to artifacts after seeing a statement about the move. Add it to the filter for such an organization.

**The stop.** `design_systems_migration_stop_requested` means a member asked to halt the run before it ended. After that point the migration begins no further projects, but anything it is already publishing continues uninterrupted. The feed keeps only an accepted request, and never more than one per migration.

**What became visible.** `design_project_artifact_published` records project content being published as a claude.ai artifact. A snapshot of one of the project's files can then be viewed outside the project's sharing settings.

**What the filter leaves out.** The admin deliberately omits `design_project_published` and `design_project_unpublished`. Those types describe a template or design system becoming discoverable by everyone in its organization, or leaving the organization's shared gallery, which is a different action from publishing an artifact.

A page of results can hold fewer than `limit` activities while `has_more` is `true`, so the admin keeps paging until `has_more` is `false`.